Hannah maintains dependencies for a small product team. Reading the Vercel self-hosted sandbox quickstart in `anthropics/claude-quickstarts`, she notices that the Anthropic library gets installed in two places, once for the deployed webhook handler and again inside each sandbox, and she asks whether the two copies line up.

The quickstart uses the same version range for both. The webhook function, `api/webhook.ts`, and the `npm install` that runs inside the Vercel Sandbox each use `@anthropic-ai/sdk ^1.0.0`. The reason is consistency between the two halves: the worker API inside the sandbox matches the one the function was built against. The function polls the self-hosted environment's queue and acks work items, while `runner/runner.mjs` in the sandbox services the claimed item through the TypeScript SDK's `EnvironmentWorker.handleItem()`.